Ingrid, a QA engineer on a Windows laptop, ran `npm install -g @anthropic-ai/claude-code@latest` over her existing Claude Code and got `ENOTEMPTY`, npm's failure to move the old package directory aside. The cleanup commands her Mac colleagues sent use `rm -rf`, and she works in PowerShell.

Windows PowerShell handles the package directory and any leftover `.claude-code-*` directories from interrupted runs in one command:

```powershell
Remove-Item -Recurse -Force "$(npm root -g)/@anthropic-ai/claude-code", "$(npm root -g)/@anthropic-ai/.claude-code-*"
```

Here `npm root -g` supplies the global package directory. If the directory on the `npm error path` line is not under the one `npm root -g` prints, Ingrid deletes the directories the error names instead. She then reinstalls, using the native installer or the `allow-scripts` fix if she is on npm 12, and confirms with `claude --version`.